**We await every delegated task before the main agent gets another turn. A colleague calls that a mistake. Who's right?**

*Our coding agent runs on Claude Fable 5.1, and I always assumed strict sequencing was the safe default.*

Your colleague has the better case. When a coding agent lets Claude Fable 5.1 hand work to subagents (helper agents started by a lead agent), the harness should not make the lead halt and wait for each one to finish. The harness is the code that runs your agent loop. On coding tasks, a lead that can continue alongside its subagents finishes sooner on average, with similar quality, token usage, and cost. Waiting stays available: give the lead a tool for waiting on a result, and Claude Fable 5.1 will often still choose to wait.